To get fixes for reported vulnerabilities as patch files, a user can choose an earlier report or have a new scan run first, then apply the resulting patches at a time of their choosing. One condition applies: the report has to match the code as it stands now. If the code has moved on and the report is stale, the user is told, and no fix is drafted against code that was never scanned. This job is called "Suggest patches" in the Claude Security plugin for Claude Code.